# The Four Competencies of the AI Fluency Framework

Claude Academy's AI Fluency for Students course teaches a model of skilled AI use called the AI Fluency Framework. Because its four competencies all begin with the same letter, it is also known as the 4D Framework. The competencies are Delegation, Description, Discernment and Diligence, and AI Fluency comes from the four working together.

**Delegation** has three components: problem awareness, platform awareness and task delegation.

**Description** is the competency of communicating with an AI. It covers three aspects of that communication: product, process and performance.

**Discernment** is critical evaluation. It operates at the same three levels that Description covers, so a person practicing Discernment evaluates product, process and performance.

**Diligence** ensures that AI is used in a way that is responsible, transparent and accountable.

| Competency | What it involves |
|---|---|
| Delegation | Problem awareness, platform awareness, task delegation |
| Description | Communicating about product, process, performance |
| Discernment | Critically evaluating product, process, performance |
| Diligence | Responsible, transparent, accountable use |

One way to remember the structure is that every D comes with a set of three. Description and Discernment share one set, Delegation has its three components, and Diligence has its three qualities of use.

These competencies keep their relevance regardless of how AI technology evolves. A student who learns to delegate, describe, discern and act with diligence can keep applying those skills as AI systems change.